**Q: Agent Battle: how does the cloud agent reach a bot on someone's laptop, and what routes does the server expose?**

In Agent Battle, Anthropic's Minecraft workshop on Claude Managed Agents, both sides meet at the event server, which has a single URL. Each participant's Minecraft bot dials outbound over WebSocket to `/relay/ws`. A per-player Managed Agent running in Anthropic's cloud connects over MCP to `/p/<key>/mcp`, and it reaches the bot through the connection the bot opened.

Three more routes live on the same server. `/api` serves the leaderboard, `/` serves the cast view shown on the projector, and `/admin` is the web panel the host uses to run the event.